A very competent two-sentence definition, often delivered in under a second, is what the lowest-cost tier produces when one prompt is sent to three Claude models. That result comes from Claude Haiku 4.5. Slightly tighter writing comes from Claude Sonnet 5. The most polished text, which is also the slowest to arrive, comes from Claude Opus 5, and a definition this short gains nothing from the extra polish.